Declaring that a tool's result is an array or a primitive, rather than an object, needed support in the high-level layer of the Model Context Protocol (MCP) TypeScript SDK as well as in its types. The reference implementation for proposal SEP-2106 (created 2026-01-06, status Final), published as `@olaservo/mcp-sdk@1.25.2-sep834.4`, added that support: array and primitive forms of `outputSchema`, a tool's result schema, became usable through the `McpServer` API. SEP-2106 pairs such results with a required fallback for pre-SEP clients, namely the JSON serialized into a `TextContent` block.